An architecture practice wants a weekly list of Claude spend that hasn't been labelled with a cost code. Its developer sends a filter with an empty entry, and the response contains the whole firm's usage, including projects that everyone knows are labelled. The key in the request reads `cost_cod`, a typo that names a tag nobody set up.

This is how project tag filters behave in the Usage and Cost Analytics API (beta, header `analytics-usage-cost-2026-08-24`). When the organization hasn't created the tag key, an empty entry on that key matches all usage. The filter therefore narrows nothing.

Whenever a project tag filter returns everything, check the key first. The tags page in claude.ai, at `https://claude.ai/admin-settings/tags`, shows each tag's name, and the developer can compare the request's key with it and correct the spelling.